**Worked example: checking a dev server's console from the Claude Code VS Code extension**

A developer is building a web app that runs on a local dev server at `localhost:3000`. She wants to know whether the page logs errors to the browser console, and she wants Claude to look for her.

The Claude Code VS Code extension can give Claude this kind of job through Chrome. She begins by checking the Claude in Chrome prerequisites, which is the step to take before a browser task. Then she goes to the prompt box, the input area at the bottom of the chat panel, and writes the task after `@browser`:

```text
@browser go to localhost:3000 and check the console for errors
```

She presses `Enter` to send it. The prompt has two parts. The `@browser` mention marks it as a browser task, and the rest describes the work: visit the local dev server and look in the console for errors. A teammate whose app runs somewhere else would keep the same shape and put his own app's address in place of `localhost:3000`.

Two behaviors shape what happens next. Claude opens new tabs for browser tasks. Claude also shares the login state of her browser, which means that any site she is already signed into is accessible to Claude.

Reading console logs is one use of `@browser`. Testing a web app is another, and it follows the same pattern: `@browser`, then the task.